**My role on Claude Platform on AWS can call `/v1/messages`, so why would token counting or the model list need anything extra?**

Those routes map to different IAM actions. `CreateInference` authorizes `POST /v1/messages`, while counting tokens has its own action, and reading model information has two more:

| Route | IAM action |
| --- | --- |
| `POST /v1/messages` | `CreateInference` |
| `POST /v1/messages/count_tokens` | `CountTokens` |
| `GET /v1/models/{id}` | `GetModel` |
| `GET /v1/models` | `ListModels` |

In the policy, write each with the service prefix, for example `aws-external-anthropic:CountTokens`. Add `CountTokens` if the role counts tokens, `ListModels` if it lists the models, and `GetModel` if it looks up a single model by ID.